A refusal comes back from the Claude API although a retry on another model was expected. An answer arrives from a model the developer didn't anticipate. A request fails with an error tied to `fallbacks`. These three symptoms are the usual troubleshooting cases for server-side fallback, a beta feature. For the first, check that the request included `fallbacks`, since the beta header alone does nothing, and whether the refusal's category is excluded. For the second, keep in mind that with `"default"` the refusal's category selects the model, through routing that Anthropic sets and can change.